**Q: If I pass my own `--allowed-tools` in the runner's wrapper script, do I wipe out the rules Anthropic sends?**

A: You don't. List flags such as `--allowed-tools` and `--disallowed-tools` accumulate across occurrences, so your rules apply on top of any that Anthropic's control plane sends. In a Claude Code self-hosted environment (public beta on Team and Enterprise plans), append the flag after `"$@"` in the wrapper script that the runner starts in place of the Claude Code binary:

```bash
#!/bin/bash
exec "$CLAUDE_RUNNER_CLAUDE_BIN" "$@" --allowed-tools "Bash(bazel *) Bash(yarn *) mcp__internal__*"
```

Because the lists add up, a shorter `--allowed-tools` list can't take permissions away. To narrow what a session may use, append `--disallowed-tools`, which denies tools even if another rule allows them.